**Do my skills, plugins and scheduled tasks come along in an export, or do I rebuild them all?**

Most come along. A Claude Desktop on third-party (3P) export moves the skills you saved, the plugins you uploaded, and your scheduled tasks. They arrive turned off, even if they were on before, so turn on the ones you want after the import. Turn a scheduled task off on the old device before you turn it on, or it runs on both devices. One group of plugins is left out: those you uploaded in the **Code** tab on a version before 4.23118.0 don't move, and you upload them again on the new device.